A city orchestra was an early adopter: its librarian has asked Claude about the sheet-music catalog through a private connection for a long while. Preparing to change the root certificate, the part-time developer opens the admin page in claude.ai and spots the words **Beta token**.

That label identifies a research preview tunnel. An existing MCP tunnel in claude.ai is one if its page shows any of these signs:

* a **Beta** badge
* a **Beta token**
* no **Connect tokens** section

A single sign is enough. Before applying the Claude Enterprise steps for replacing the tunnel's certificate authority (CA), the developer should read the "Upgrading from research preview" guidance, which comes first for such a tunnel. An Owner or Primary Owner can open the page from **Organization settings > Tunnels** (https://claude.ai/admin-settings/tunnels) to check for the signs.